**Q: The DrugBank plugin for Claude mentions "modality-fit targets." As I read it, that means targets that are already validated but where existing drugs have problems my modality might solve. Have I got it?**

You have. In the DrugBank plugin for Claude, discovering modality-fit targets means finding validated targets where the incumbent drugs carry liabilities that your modality could address. Two conditions come together: the target is validated, and the drugs already acting on it have liabilities that your modality could deal with. This is one of the uses DrugBank lists for the plugin, next to target diligence and landscape analyses, and it needs an active Biopharma OS account.